**True or false: five claims about Claude Managed Agents**

Each statement concerns Claude Managed Agents, which is in beta. Decide before reading the answer.

**1. An MCP server that speaks only SSE can't be used.**
False. Model Context Protocol (MCP) servers should support the streamable HTTP transport, but an automatic fallback keeps SSE-only servers working even though SSE is deprecated.

**2. A private MCP server is reachable.**
True. MCP tunnels connect Managed Agents to private servers. Remote servers qualify by exposing an HTTP endpoint.

**3. `workflow_run.created` is always followed by a status event.**
False. A status event normally follows, but after an interrupt it might not. The creation event, which appears when the session's agent has dynamic workflows turned on, is still informative by itself: it holds `workflow_run_id`, `name`, `description` and the declared `phases` (`Name`, `Description` and `Phases` in C# and Go).

**4. A `system.message` event affects one turn and works on every model.**
False on both counts. The privileged system-level context that it appends applies to the accompanying turn and to all turns after it. Only certain models accept it, and an unsupported primary model produces a rejection with `model_does_not_support_mid_conversation_system`.

**5. `event_start` reveals the ID of an event that is still being generated.**
True. On a stream that has opted into event deltas, which are preview events, `event_start` carries the `type` and `id` of the upcoming event, and `event_delta` events deliver its content in increments, labeled with `event_id`. Neither type is ever persisted.